A demand generation marketer wants to find companies outside his current account base and narrow them by CRM data and score. He needs to know whether those filters will work on companies his team has never tracked.

They will not, according to the Prospector usage guide in the Common Room plugin from the anthropics/knowledge-work-plugins repository. Net-new companies are `ProspectorCompany` records, and they accept only firmographic filters (facts about the company itself) and technographic filters (the technology it uses). Accounts already in the Common Room workspace are `Organization` records. They support all firmographic filters plus signal-based, score-based, segment-based and CRM filters. For his net-new search he has to describe the companies firmographically or technographically. CRM and score filters become available when he is filtering accounts already in the workspace.